Claude Managed Agents lowers latency by removing sandbox startup from the path to the first response. Claude begins reasoning immediately while the environment (the sandbox container where tools run) spins up in parallel, and a session that never runs a tool skips the container entirely. Without this architecture, a container must be spun up for every session, including those where the agent only needs to think. In Anthropic's testing, the design cut time-to-first-token by roughly 60% in the median case (p50) and by over 90% in the slowest cases (p95).